A 600-token prefix is long enough for Claude prompt caching only in the 512-token tier: Claude Opus 5.6, 5.5 and 5; Fable 5, 5.1 and 5.2; Mythos 5, 5.1 and 5.2; Sonnet 5.6 and 5.5; and Haiku 5.5 (confirm their values in the prompt caching docs first). Opus 4.8, 4.1 and 4 need 1024 tokens, as do Claude Sonnet 5 and Sonnet 4.6, 4.5 and 4. Opus 4.7, Mythos Preview and Haiku 3.5 need 2048. Opus 4.6, Opus 4.5 and Haiku 4.5 need 4096. Each figure is that model's minimum cacheable prefix.